Someone outside a Claude Team or Enterprise organization can be shown just one kind of content, and the organization's settings must permit it. That content is an artifact, meaning something Claude built during a chat, like an interactive page or tool. Outside sharing happens by email invitation or by link, and Owners control both. A Team organization starts with email invitations turned on by default, while an Enterprise organization starts with them turned off.